**Exercise set: will the Claude Messages API accept this `messages` array?**

Each line lists turns in order, on a model that supports mid-conversation system messages, such as Claude Haiku 5.5. A *text system message* is a `role: "system"` message with `text` blocks. An *effort-only message* has empty content and only sets the effort level. A *paused turn* is an `assistant` turn ending in a server tool result.

1. User question, text system message, end of array.
2. User question, text system message, second user message.
3. User question, plain assistant reply, text system message.
4. User question, plain assistant reply, effort-only message.
5. User question, assistant `tool_use`, text system message, user `tool_result`.
6. User question, paused turn, text system message.
7. User question, paused turn, system message with a `tool_removal` block.

**Answers**

1. Accepted. It follows a `user` turn and closes the array.
2. A 400 error. Only an `assistant` turn or the end of the array may come next.
3. A 400 error. An `assistant` turn qualifies as the predecessor only when it ends in a server tool result.
4. Accepted. An effort-only message renders nothing, may follow any turn and may even come first. It must still be placed after everything already sent.
5. A 400 error. The message separates a `tool_use` block from its `tool_result`. Placing it after the `tool_result` turn works, since that counts as a `user` turn.
6. Accepted. Text is allowed after a paused turn.
7. Not accepted. Neither `tool_removal` nor `tool_addition` blocks, which belong to the beta tool changes feature, can directly follow a paused turn. Resume the turn, then send the change in the next system message.